Claude for Teams is a self-service plan through which an organization can deploy Claude Code. It includes collaboration features, admin tools, SSO (single sign-on), billing management and server-managed settings. Those server-managed settings provide organization-wide configuration of Claude Code. The plan is best suited to smaller teams that need to get started quickly.